A briefing that halts partway, or that prints "Error: Gmail authentication failed. Please re-authenticate." in its Watch List section, leaves the owner looking at a broken tool instead of a useful briefing, and it costs the owner's trust. The risk is tied to Gmail authentication, which is characterized as intermittently flaky. Both the characterization and the warning come from the gotchas file that Anthropic includes with the business-pulse skill in its small-business plugin, under the heading "Gmail auth failure mid-pulse."